**402 on a customer-billed request: out of credit, or over a limit?**

*Requests we bill to one linked customer now return 402. How do I tell which cause it is?*

The response won't tell you. In Linked billing, the Claude Platform OAuth beta that bills Claude API requests to a customer's own Claude organization, the API can refuse a request with a 402 when nothing on the billed organization's account is able to pay for it. The related error is `linked_organization_spend_limit_reached`, and the response doesn't distinguish missing credit from a spend limit.

Anthropic never falls back to billing you. Unless your organization is limited to billing customers, you can resend the request as one you pay for, with `bill_to` set to `self` in the body's `billing_policy` field or with no `billing_policy`.